**Review comments on a Claude Code rollout plan**

A platform engineer drafted a plan for moving a team to Claude Code 2.1.285. The reviewer quoted four lines and corrected each.

> "If an admin removes access to the default model on Bedrock, sessions will fail."

This is out of date. Version 2.1.285 (September 29, 2026) made Bedrock and Vertex AI sessions move to an older available model of the same tier in that case. The plan should also mention that Bedrock and Vertex start-up model checks began remembering unusable models for up to a day instead of testing them at each launch.

> "Our Anthropic API users set `ANTHROPIC_DEFAULT_OPUS_MODEL`, so a safety-related model switch goes by that pin."

Version 2.1.284 (September 28, 2026) changed this. In sessions that pin an Opus model with that variable or with `modelOverrides`, the Anthropic API became the one to pick the replacement model for each kind of flag.

> "Our identity provider issues only certificate credentials, so the Claude apps gateway cannot authenticate to it."

The 2.1.284 release covered this situation. It added certificate client authentication (`private_key_jwt`) between the gateway and its identity provider, intended for providers that hand out certificates in place of client secrets.

> "Gateway telemetry cannot go directly to Google Cloud."

Since 2.1.284 it can. Put the following on the `telemetry.forward_to` destination:

```
auth: { google: {} }
```

That option let the gateway send telemetry straight to Google Cloud's OTLP endpoint with the gateway's own Google Cloud credentials.